Three client teams at an advertising agency each run a different identity provider, and one developer is writing a runbook for pointing their discovery documents at an MCP tunnel in Claude Enterprise. "Edit the metadata" turns out to mean a different location for each.

For split metadata, where Claude gets a tunnel hostname and browsers get another, the runbook needs three cases. The usual document to edit is `/.well-known/oauth-authorization-server`. A server that publishes only `/.well-known/openid-configuration` gets the edit there. When the new `issuer` has a path, such as `/realms/example`, the path is appended, and the document is `/.well-known/oauth-authorization-server/realms/example`. In that last case the MCP server's `authorization_servers` entry must repeat the `issuer` with its path. The runbook should also warn that clients on the agency's own network, such as Claude Code on a member's computer, can't sign in after the edits.